**What credentials does the `hello` demo server want? I never set any, yet the Console shows "Needs vault."**

It wants none. The sample MCP server in the quickstart for MCP tunnels on Claude Platform (research preview) requires no authentication. When you add it to an agent under **MCP servers** in the Claude Console, its card may show **Connect** or **Needs vault**, and you can disregard either one. Set **Subdomain** to `echo` and **Path** to `mcp`, select an environment, and click **Create session**. This advice is specific to the sample server and rests on that server having no authentication.